A **routing rule** in Claude for Government takes the form "if a person matches this condition, place them in this organization." Tenant administrators write these rules on the Identity and access page. No default organization or fallback exists, so a new person who matches none of the rules is refused. A tenant with zero rules admits no new person at all, and the page displays a banner saying that no routing rules are configured until the first one is added.